The prerequisites in the Zoom plugin's Electron setup guide are three items needed before integrating the Zoom Meeting SDK into an Electron app. First comes an Electron and Node toolchain compatible with whichever SDK package has been chosen. Second is a native build toolchain, used for compiling Node addons. Third is a backend endpoint that signs the SDK JWT (JSON Web Token). The guide is part of the partner-built Zoom plugin in Anthropic's knowledge-work-plugins repository.